Priya maintains a small internal library, and the multi-agent runs that Claude plans for her involve more agents than she thinks her tasks need. She has been typing "please use fewer agents" into every prompt.

A setting in Claude Code covers this preference. Version 2.1.202 (July 6, 2026) added "Dynamic workflow size" to `/config`. A dynamic workflow spawns agents to do its work, and this option controlled how large Claude generally made such workflows, with small, medium and large agent counts to choose from. Priya can open `/config`, find "Dynamic workflow size" and pick small.

The setting arrived as an advisory guideline, not an enforced cap. It steers the usual size of a workflow, so Priya cannot treat the small option as a guaranteed maximum number of agents.